At an online bookstore, Hana wants to lower the daily token allowance for the recommendations workspace without disturbing its per-minute caps. Her draft script reads every current limit and resends them all, in case anything omitted gets wiped. That step is unnecessary with the Claude API's Set Workspace Rate Limits endpoint, `POST /v1/organizations/workspaces/{workspace_id}/rate_limits/{rate_limit_id}`. Only the limiter types named in the request change, and types not named keep their current value.

The request body is a `limits` array of 1 to 16 `WorkspaceRateLimitUpdateValue` items, each holding a `type` (the limiter) and a `value`. Hana sends only the one she means to change:

```json
{"limits": [{"type": "tokens_per_day", "value": 5000000}]}
```

Her workspace's `requests_per_minute` and `output_tokens_per_minute` values stay as they were. The array needs at least one item.